Some requests to Claude call for more than a reply that gets read once. A dashboard, prototype, deck, design or document is something a person goes on to edit, reuse or share, and a long stretch of text or code inside the chat is an awkward home for it. Claude handles such standalone work by building it in its own window next to the conversation. That output is called an artifact. Anyone who wants to be certain of getting one can tell Claude directly: "Create this as an artifact."